The earnings-analysis skill, which lives in the earnings-reviewer agent plugin of Anthropic's financial-services repository, names its DOCX report with a fixed pattern built from the company, the quarter and the year:

```
[Company]_Q[Quarter]_[Year]_Earnings_Update.docx
```

The example that the skill gives for this pattern is `Nike_Q2_FY24_Earnings_Update.docx`.